# Briefing for owners of repositories that run validate-plugins

**What the action is.** validate-plugins is a composite GitHub Action kept in anthropics/claude-plugins-community. It provides CI validation for Claude plugin marketplace repositories and is designed to be dropped into any `*-plugins` repository unchanged.

**What you must do.** Pin the action to a full commit SHA, the hash that identifies a single commit. The `uses:` line in your workflow has this form, shown with the example SHA from the action's RELEASING.md file:

```yaml
- uses: anthropics/claude-plugins-community/.github/actions/validate-plugins@2b3c4d5e6f7a8b9c0d1e2f3a4b5c6d7e8f9a0b1c
```

RELEASING.md labels the same line ending in `@main` or `@v1` as wrong and says not to ship it.

**Why the rule exists.** Branch names and tags are mutable refs. According to RELEASING.md, following a mutable ref lets anyone with push access to anthropics/claude-plugins-community run arbitrary code in the CI of every consumer, including yours.

**How updates reach you.** New versions arrive through the maintainers' five-step release process. They merge the changes to `main`, note the merge commit SHA with `git rev-parse HEAD`, tag that SHA, and update the "current SHA" line in the README usage block. Last, they open pull requests against the consuming repositories that bump each pinned SHA, so expect an upgrade to appear in your repository as a pull request changing the hash after the `@`.

**What release tags are for.** The tags created during a release are there for human reference only. Do not put one in your workflow, because the `uses:` line takes the commit SHA.